**Q: My Zoom app can be a sidebar panel, an immersive layout or a camera overlay. How does the code tell which one it is right now, and how do I get back to the sidebar?**

In the Zoom Apps SDK, `zoomSdk.getRunningContext()` returns an object with a `runningContext` value. For the Layers API, three values matter: `inMeeting` is the default sidebar panel, `inImmersive` means immersive mode (either Team or Presentation), and `inCamera` means the app is running as a virtual camera with off-screen rendering. The value changes automatically when `runRenderingContext()` is called. To leave, call `zoomSdk.closeRenderingContext()`, which returns the app to the sidebar and sets the context to `inMeeting`.

```javascript
const { runningContext } = await zoomSdk.getRunningContext();

await zoomSdk.closeRenderingContext();
// runningContext becomes "inMeeting"
```